The High-Level Scenarios page of the React Native Meeting SDK reference belongs to the partner-built Zoom plugin, a Claude plugin for planning, building and debugging Zoom integrations that is kept in Anthropic's knowledge-work-plugins GitHub repository. It lists four kinds of app. The first is a customer-facing mobile attendee app, the second a mobile host operations app, the third a kiosk-style controlled join flow, and the fourth a support/field workforce app.